**Audit findings: Claude API access through Idira SWA**

Scope: Workload Identity Federation rules that let Idira Secure Workload Access (SWA) workloads exchange JWT-SVIDs (short-lived tokens carrying a SPIFFE ID) for Claude API access tokens.

**Finding 1: wildcard without a slash.** One rule sets `subject_prefix` to `spiffe://prod.example.com/k8s-nodegroup/ns/my-namespace/sa/my-service-account*`. A trailing `*` admits every workload whose SPIFFE ID starts with the prefix, and this prefix also covers `my-service-account-2`. These IDs end in a pod name, so a wildcard at the end is the right approach, but a `/` must precede it. Corrected value:

```
spiffe://prod.example.com/k8s-nodegroup/ns/my-namespace/sa/my-service-account/*
```

**Finding 2: wildcard mid-ID with no condition.** A second group of workloads has a container name earlier in the ID. The rule places `*` at the position of that name, which is correct, and then stops. Any workload sharing the shortened prefix gets access. Add a `condition` that checks the rest of the ID.

**Finding 3: unsafe token inspection.** An internal debugging note tells engineers to paste JWT-SVIDs into a web-based decoder. A JWT-SVID is a live credential. Rewrite the note so that `iss`, `sub`, `aud` and the lifetime are inspected where the workload runs: with `kubectl exec` in the application container on Kubernetes, or as the workload's user on VMs and bare metal.

**Finding 4: federation not in use.** One service receives replies from Claude, yet the **Authentication events** tab in the Claude Console records no exchange for it. The SDK is therefore authenticating with a different credential. Unset `ANTHROPIC_API_KEY` and `ANTHROPIC_AUTH_TOKEN` on that service, retry the call, and look for an exchange on the tab.